**Why does the Claude add-in in Word show fewer models than Claude.ai?**

*I see a longer model picker on Claude.ai than in Word. Is my install broken?*

Your install is probably fine. Claude for Word is part of Claude for M365, Anthropic's set of Microsoft 365 add-ins, and it offers a curated subset of the Claude models: the ones that work best for Office tasks. The list in the add-in can therefore be shorter than the one in Claude.ai. When you sign in with a Claude account, your organization's model access settings narrow it further, and a model appears only if your role permits it. Connections through a third-party platform or LLM gateway get their models from that platform and your admin's configuration instead.